# Completing MCP Inspector OAuth when the CLI runs on a remote VM

When the MCP Inspector CLI runs on a remote VM and a person must sign in from their own browser, the work splits into a handoff and a wait. Before starting, have a web Inspector running on the VM and export its `MCP_INSPECTOR_API_TOKEN` in your shell, since a handoff link made without it is rejected. Produce the login details with `--print-handoff`, give them to the person, and hold the `tools/list` call until the token arrives with `--wait-for-auth`.

```bash
# Print the login details for the human
mcp-inspector --cli --server-url https://api.example/mcp --print-handoff

# Wait for the token, then call
mcp-inspector --cli --transport http --server-url https://api.example/mcp \
  --wait-for-auth 120 --method tools/list
```